**Bitdefender connector for Claude**

The Bitdefender connector is listed in the Claude marketplace on claude.com, where an "Add to Claude" link lets a user add it to Claude. Its listing describes it as a collection of free tools. The stated aim of those tools, in the listing's words, is to "help users avoid malware, phishing attempts, and counterfeit websites." That description is the listing's own claim about what the connector does.